**Design note: splitting a 24-intent Claude routing prompt into a tree**

*Context.* In this hypothetical project, a support team routes tickets with one Claude API prompt that lists every intent, meaning every category of customer request. The list has grown to 24.

*Problem.* More classes require more examples, and the prompt is turning unwieldy. At 20 or more intent categories, a hierarchical system made from a mixture of classifiers is worth considering as an alternative, and this router has passed that point.

*Proposal.* We organize the intents into a taxonomic tree and then create classifiers at each level, so that routing cascades from broad to narrow. The first classifier assigns a ticket to "Technical Issues," "Billing Questions" or "General Inquiries." A sub-classifier for the chosen category refines the label. Under Billing Questions, for example, the choices are Invoice Clarification, Payment Processing and Refund Requests.

*Expected gain.* Every parent path can have a different prompt. Context-specific prompts allow more targeted classification, which can improve accuracy and handle customer requests with more nuance.

*How we decide.* Our evaluation script already returns what we need to compute accuracy and cost per classification, but those values alone do not define a good result. We will set clear thresholds and benchmarks, then measure both the single prompt and the tree against them. Fixed thresholds let us determine impartially, over many tests, which method is better for us and what still has to change to meet our requirements.